Three numbers are blank in the design note for a sports-ticketing company's Claude usage timeline: how fresh the data is, how long it lasts, and where it starts. The developer plans to read events from the Compliance API Activity Feed, the record of who did what and when in the organization.

New events are queryable within 1 minute of occurring, and the feed retains 6 years of organization activity. The starting point is, at the earliest, the moment the Compliance API was first enabled for the organization. Recording is not retroactive and earlier activity is not backfilled, so the timeline should label that date as its origin.

One case breaks the rule. For an organization enrolled in Access Transparency, Access Transparency events are recorded even while the Compliance API is off, so some of them may predate first enablement. The importer should accept those older timestamps.